**`agent.message` carries text, `agent.thinking` carries a signal**

`agent.message` is where a Claude Managed Agents session delivers the agent's text output, and it is the event to render for a user. `agent.thinking` has a narrower job. It is a progress signal saying that the agent is thinking, and it does not include the thinking content. A client can use it to indicate activity, but it has no reasoning text to extract or display from that event.